# Questions and Answers: How the Rust MCP Client Exits

These answers describe the client in the Rust version of the Model Context Protocol (MCP) tutorial "Build an MCP client".

**What happens when no server command is given?**
`main` collects all arguments after the program name as the MCP server command. An empty list makes it print `Usage: cargo run -- <server_script_or_binary> [args...]` and terminate with exit status 1. This check comes before the client is created.

**How does a user leave the chat?**
At the `Query: ` prompt of `chat_loop`, typing `quit` in any letter case ends the loop. So does closing standard input, which makes `read_line` return 0. A blank query does not exit; it is skipped.

**Does cleanup run if connecting or chatting returns an error?**
Yes. Both steps run inside `let result = async { ... }.await;`, which stores the outcome without returning from `main`. The order afterwards is fixed:

```rust
let cleanup_result = client.cleanup().await;

result?;
cleanup_result?;
```

Errors propagate only once `cleanup` has finished, with the error from connecting or chatting checked first.

**What does cleanup stop?**
It ends the MCP session and the child process that runs the server. The session is moved out of the client with `take()`, and the result of cancelling it is discarded:

```rust
if let Some(session) = self.session.take() {
    let _ = session.cancel().await;
}
```

When the client holds no session, the block is skipped and `cleanup` returns `Ok(())`.